**Does `providerChainResolver` on `AnthropicBedrock` return my access keys directly? And where does the region go?**

No, there is one layer in between. In the Anthropic SDK for AWS Bedrock (`@anthropic-ai/bedrock-sdk`, for TypeScript and JavaScript), `providerChainResolver` is an async function that returns a credential provider function, and the provider is what returns the keys. The AWS region is set with the separate `awsRegion` option:

```js
import { AnthropicBedrock } from '@anthropic-ai/bedrock-sdk';

const customCredentialProvider = async () => {
  return {
    accessKeyId: 'your-aws-access-key-id',
    secretAccessKey: 'your-aws-secret-access-key',
    sessionToken: 'your-aws-session-token', // Optional, if using temporary credentials
  };
};

const client = new AnthropicBedrock({
  awsRegion: 'us-east-1',
  providerChainResolver: async () => {
    return customCredentialProvider;
  },
});
```

This setup is meant for non-Node environments, like Vercel Edge Runtime, where the default AWS credential provider chain isn't available.